**Which events make up a thinking block in a Claude stream?**

*I'm adding a collapsible "reasoning" box. I need to know when to open it and where to read what goes inside. Anthropic Python SDK, Claude Opus 5.6.*

Open the box on a `content_block_start` event whose `event.content_block.type` equals `"thinking"`. Fill it from `content_block_delta` events whose `event.delta.type` is `"thinking_delta"`; the text lives in `event.delta.thinking`.

```python
with client.messages.stream(
    model="claude-opus-5-6",
    max_tokens=64000,
    thinking={"type": "adaptive", "display": "summarized"},
    messages=[{"role": "user", "content": "Find the flaw in this plan"}]
) as stream:
    for event in stream:
        if event.type == "content_block_start" and event.content_block.type == "thinking":
            print("\n[Thinking...]")
        elif event.type == "content_block_delta" and event.delta.type == "thinking_delta":
            print(event.delta.thinking, end="", flush=True)
```

Keep `"display": "summarized"`, because on Claude Opus 5.6 the default leaves thinking text empty. On that model the summary also arrives only when its thinking block finishes.